**Where the Workday Goes: The Argument in Anthropic's Claude Cowork Product Guide**

Anthropic's product guide for Claude Cowork, a Claude product that takes on assigned tasks and can read a user's folders and connect to their apps, makes a case about how knowledge workers spend their time. A large share of the day, it argues, goes to gathering context: locating the documents, messages and history that a piece of work depends on.

The guide offers three illustrations. A weekly update takes ninety minutes, and eighty of those minutes are spent finding things. Preparing for a meeting means opening the invite, the last three documents that the attendees touched, and whichever Slack channel the project lives in. Catching up after a day off becomes a half-day project in itself. In the guide's words, "None of this is the work you were hired to do, but it's where the day goes."

Claude Cowork is presented as shifting this balance, on a condition. Once it is reading the user's folders and is connected to the user's apps, the guide says, gathering stops being something the person does and becomes something already finished by the time they sit down.

Two consequences follow in Anthropic's account. The first concerns recurring chores that never justified a dedicated tool. The guide names Friday updates, Monday catch-ups, meeting prep and inbox triage, and says that these happen in the background. The second concerns work that does require the person, which now gets "the version of you that hasn't already spent four hours hunting for context."